Pydantic's `ge`, `gt`, `le`, `lt`, `multiple_of`, `max_digits`, and `decimal_places`, along with `example`, get position-dependent treatment in Claude structured outputs schemas. On an object, or next to `anyOf` or `$ref`, each returns a 400 error. Anywhere else, the Claude API accepts the keyword without enforcing it. The fragment below is accepted, but it places no lower bound on the value. Some rules differ on Claude 5.5 and earlier models.

```json
{ "type": "integer", "ge": 0 }
```